During a busy sales weekend, some conversation histories vanished from the Redis server behind Marcus's shopping assistant, and nothing announced the loss. The same server also holds his page cache.

Marcus stores transcripts with the Redis reference adapter for `SessionStore` in the Claude Agent SDK for Python. If Redis evicts keys, session data is silently dropped. Before running this adapter in production, he should set `maxmemory-policy noeviction` or give the transcripts a dedicated DB.

A second point concerns growth. The adapter keeps transcripts in Redis lists, and those lists are unbounded. If Marcus wants old sessions to expire, he has to add a TTL (time to live) himself by subclassing `RedisSessionStore` and using the Redis `EXPIRE` command. The adapter is reference code that he copied into his project, and it is not maintained as production code.